`Claude_Data.Prod` seemed like a sensible bucket name to the developer of a real-estate listing writer, who also has the company's AWS Organizations ID on the clipboard for the next prompt. Neither value is right for the Terraform setup file of an Enterprise Frontier Safeguards (EFS) customer-held bucket on Claude Platform.

`bucket_name` takes 3 to 63 characters, limited to lower-case letters, digits and hyphens, with a letter or digit at each end. `claude-data-prod` has a valid form. The name must also match the one entered in the Claude Console or, when another company registers the bucket, the one given to that company.

`organization_id` means the Anthropic organization ID, which is a different thing from the AWS Organizations ID. It has to be copied exactly from the Console or as it was given, because with any other value Anthropic cannot use the IAM roles.